**Will enabling desktop control overwrite my instructions?**

No. Instructions that a developer supplies through the `system` parameter of a Claude API request survive, just as they do with regular tool use. The API combines them with text of its own, which opens by telling the model that its functions include "a sandboxed computing environment" and that files and external resources are reachable only by invoking those functions. This added text is the computer use-specific system prompt, a close relative of the tool use system prompt, and the API produces it whenever the request includes the computer use tool.